Event-driven automation in a Claude Code plugin is built around hook events. Nine of them are SessionStart and SessionEnd, PreToolUse and PostToolUse, Stop and SubagentStop, plus UserPromptSubmit, PreCompact and Notification. Guidance on each of these events comes from hook-development, one of the seven skills in plugin-dev, Anthropic's Plugin Development Toolkit in the `claude-plugins-official` GitHub repository.